**Placement of a progress update block**

A progress update (Claude API beta, on supported models such as `claude-opus-5-6`) is its own `thinking` block with its own signature. It sits right before the `tool_use` or `server_tool_use` block that it introduces, after any reasoning block. With `display: "updates"` and the `thinking-display-updates-2026-08-18` beta, a typical response has an empty reasoning block, then the update, then the tool call:

```json
{
  "content": [
    {
      "type": "thinking",
      "thinking": "",
      "signature": "EqMBCkYICxIM..."
    },
    {
      "type": "thinking",
      "thinking": "Tokens in auth.py last an hour. Checking whether session.py refreshes them.",
      "signature": "Es8CCkYICxIM..."
    },
    {
      "type": "tool_use",
      "id": "toolu_01A09q90qw90lq917835lq9",
      "name": "read_file",
      "input": { "path": "session.py" }
    }
  ]
}
```